**If we start out fetching Compliance API activities by date range and later move to cursors, do we have to rewrite our parser?**

No. Anthropic's Compliance API Activity Feed supports both patterns, and they return identical `Activity` objects, so your parsing code carries over. What changes is the state your client persists between calls.

With periodic window polling, each request is bounded by `created_at.gte` (the lower time bound) and `created_at.lt` (the upper one). With cursor-driven incremental reads, you save a cursor from one response and send it on the next request. The migration work is therefore in the fetching layer: you replace the time bounds with a stored cursor and find a durable place to keep it between runs.